**I assumed the 5-minute cache timer on Claude only starts once the response finishes, so my agent can wait on a slow tool call. Is that how it works?**

No. The 5-minute time-to-live (TTL) of Claude's prompt cache counts from the start of the request. If an agent blocks on tool calls or subagent requests that run longer than 5 minutes, the parent's cache expires before the result comes back. The next turn then has to rewrite the cache at 1.25× the normal input price (2× for a 1-hour cache) instead of paying the cheap read price. For agents that wait this long, Anthropic suggests considering a 1-hour TTL on the prefix, and it also advises avoiding synchronous tool calls and subagents that outlive the TTL.